**The `worktree.baseRef` setting**

`worktree.baseRef`, added in Claude Code 2.1.133 (May 7, 2026), selects the starting point for new git worktrees created by `--worktree`, by `EnterWorktree`, and for agent isolation. It takes two values: `fresh` branches from `origin/<default>`, the remote's default branch, and `head` branches from local `HEAD`. The default is `fresh`. That default changed `EnterWorktree`'s base back to `origin/<default>`, after it had used local `HEAD` since 2.1.128. Unpushed commits carry into new worktrees with this value:

```
worktree.baseRef: "head"
```